`external_key_id` is the field that attaches a customer-managed encryption key (CMEK) to a Workspace in the Claude API's beta Create Workspace endpoint, `POST /v1/organizations/workspaces`. On Claude Platform on AWS, the key is validated against that specific Workspace at the time it is attached. As a result, a problem with the key policy is reported as an error on the same request that attaches the key.